The MCP inspector's OAuth procedure yields a test access token for the MCP connector (beta) of the Claude Messages API, which reaches remote Model Context Protocol (MCP) servers. With the inspector running:

1. In the left sidebar, set **Transport type** to **SSE** or **Streamable HTTP**.
2. Enter the MCP server's URL.
3. In the right area, click **Open Auth Settings** after **Need to configure authentication?**.
4. Click **Quick OAuth Flow** and authorize on the OAuth screen.
5. Click **Continue** through the **OAuth Flow Progress** steps until **Authentication complete** appears.
6. Copy the `access_token` value.